An operations engineer deployed a tool server for her team and forgot to configure the upstream credential. She would rather the process refuse to start than come up and fail on every call.

The MCP TypeScript SDK v2 example server in the mcp-builder skill (Anthropic's anthropics/skills repository) checks for its key at startup. It reads the key from the environment variable `EXAMPLE_API_KEY`, and if nothing is there it logs a message and exits with code 1:

```typescript
const API_KEY = process.env.EXAMPLE_API_KEY;

if (!API_KEY) {
  console.error("EXAMPLE_API_KEY environment variable is required");
  process.exit(1);
}
```

The message goes through `console.error`, which writes to stderr; on the stdio transport, stdout carries the protocol. When the key is present, each upstream request sends it as a bearer token:

```typescript
headers: { Authorization: `Bearer ${API_KEY}`, Accept: "application/json" },
```